**"Claude Max, Ultra, or Pro is required" despite a Team or Enterprise plan**

Someone whose organization provides Claude Code through a Team or Enterprise plan can still hit an error saying that Claude Max, Ultra, or Pro is needed to connect. The cause is the choice made at setup: the login method picked on the Claude Code setup screen was the wrong one. Signing in again with the account tied to the person's primary work email address is the remedy to try, and the command that starts that process is `/login`.